A Model Context Protocol (MCP) server can ask for user input (elicitation) and a generated message (sampling) together. The sampling half might look like this:

```json5
"capital_of_france": {
  "method": "sampling/createMessage",
  "params": {
    "messages": [{
      "role": "user",
      "content": { "type": "text", "text": "What is the capital of France?" }
    }],
    "modelPreferences": {
      "hints": [{ "name": "claude-3-sonnet" }],
      "intelligencePriority": 0.8,
      "speedPriority": 0.5
    },
    "systemPrompt": "You are a helpful assistant.",
    "maxTokens": 100
  }
}
```

The reply, keyed identically, is a CreateMessageResult with `role`, `content`, `model` and `stopReason`. SEP-2322 (created 2026-02-03, a Final historical record) shows both requests in one `inputRequests` map.